A tabletop with five incidents in the same week is the practice exercise Anthropic recommends for incident response. It first suggested the format in an earlier guide and said in "Seven security projects for defenders to start now" (December 18, 2026) that it still thinks it is the right exercise. Participants should include legal, communications, and the executives who would make the hard calls, and one scenario should have a key supplier or the identity provider compromised. CISA's tabletop packages and NIST SP 800-61 Rev. 3 are named as good places to start.